# Questions from a long ultracode session in Claude Code

Ultracode is the Claude Code setting (`/effort ultracode`) under which Claude plans dynamic workflows, scripts that orchestrate many subagents, for each substantive task. Workflows are available on all paid plans (on Pro, enabled in `/config`), with Anthropic API access, and on Amazon Bedrock, Google Cloud's Agent Platform, and Microsoft Foundry.

**Why did one request take so long and use so many tokens?**
Claude can turn a single request into a chain of workflows, for example understanding the code, making the change, then verifying it. Each request costs more tokens and time than it would without a workflow, and on a subscription plan a session or weekly limit arrives sooner. Switch ultracode off for routine work.

**Why was there no warning or approval prompt?**
Enabling ultracode already opts you in to large runs. While it is on, the `Large workflow` warning is not shown, auto permission mode does not ask you to approve the first workflow launch, and the concurrent subagent limit is not enforced for subagents Claude spawns with the Agent tool.

**How do I find a particular agent?**
Open the run's progress view with `/workflows`, where each phase shows its agent counts. Choose a phase with `↑` / `↓` and open it with `Enter` or `→`. Press `f` to filter its agents by status, and again to cycle. `Enter` or `→` opens an agent's detail, and `Esc` or `←` backs out one level.

**What does the detail tell me?**
It shows the prompt, the result, recent tool calls marked with a state such as failed or still running, and the agent's own task list with statuses if it keeps one. `Enter` expands it to the full prompt and result, plus each call's input and the start of its result. Use `j` / `k` when it overflows.